**Where's the thinking count in a Messages API response?**

*Looked at `usage`, saw `output_tokens`, nothing obvious about reasoning. Am I missing a field?*

Go one level deeper. The figure you want is `thinking_tokens`, nested under `output_tokens_details`, so the full path is `usage.output_tokens_details.thinking_tokens`:

```json
{
  "usage": {
    "output_tokens": 505,
    "output_tokens_details": {
      "thinking_tokens": 163
    }
  }
}
```

This example response reports 505 output tokens and 163 thinking tokens. Expect the number to move around, because under adaptive thinking Claude determines for each request whether to think and how much. In one test at the default effort, a question about a capital city took 0–6 thinking tokens, while a pricing problem with two options took 90–163.